Before asking for support on a failed installation or setup of Claude Desktop on third-party (3P), put together what your Anthropic representative needs in order to investigate. The order is to generate the `.zip` file on the machine that has the problem, look through the files it contains, and only then send it to the representative. That `.zip` file is the diagnostic report, available under **Help → Troubleshooting → Generate Diagnostic Report**.